You open a scheduled deployment's runs on a self-hosted Claude Managed Agents server, looking for the reason its sessions stopped, and find no error. Ask two questions. Were the servers overloaded or offline? That produces runs that are late or skipped. Does the server rely on an authorization service that you supply yourself? If it does, that's the cause, since a server configured with your own authorization service doesn't run schedules.